`batch.ProcessingStatus` can be compared directly with the string `"ended"` in the Anthropic C# SDK, and that comparison serves as the completion test for a Claude message batch. While the two differ, the program keeps polling. `ResultsStreaming`, the method that reads the batch's results, is called only once the status equals `"ended"`.

```csharp
while (batch.ProcessingStatus != "ended")
{
    await Task.Delay(TimeSpan.FromSeconds(60));
    batch = await client.Messages.Batches.Retrieve(batch.ID);
}
// Status is now "ended"; ResultsStreaming is called next.
```